A 30-40% reduction in partner inquiries to quality assurance (QA) staff and an average of 53 partner questions handled each day are the numbers Anthropic reports for one Korean retail deployment of Claude. The questions came from product partners who work with the retailer's QA teams. According to Anthropic's case study, the retailer is Lotte Homeshopping, and the questions were processed through its AI assistant Moni.